Setting up a new tunnel is how the Owner and the engineer who runs the stack restore service after an MCP tunnel compromise in Claude Enterprise. First, rebuild or replace any cluster or host that could be compromised. Then follow the Helm setup or the Docker Compose setup, using new tokens and a new certificate authority (CA), and add the connectors again.